**The `inputRequests` field (MCP 2026-07-28)**

`inputRequests` is an optional field of `InputRequiredResult`, the response an MCP server uses to ask for more input in the Multi Round-Trip Requests pattern. It is a map. The server assigns its keys, which MUST be unique within the scope of the request, and each value MUST be an `ElicitRequest`, a `CreateMessageRequest` or a `ListRootsRequest`. This map holds one elicitation under the key `github_login`:

```json
{
  "github_login": {
    "method": "elicitation/create",
    "params": {
      "mode": "form",
      "message": "Please provide your GitHub username",
      "requestedSchema": {
        "type": "object",
        "properties": {
          "name": { "type": "string" }
        },
        "required": ["name"]
      }
    }
  }
}
```